Once raw recording has started without error, a bot built on the Zoom Meeting SDK for Linux still has to subscribe to the raw audio. The `meeting-sdk/linux` skill in the partner-built Zoom plugin for Claude does this by creating an audio delegate and handing it to the `subscribe` method of the object returned by `GetAudioRawdataHelper()`. Here `record_ctrl` is the meeting recording controller:

```cpp
SDKError record_err = record_ctrl->StartRawRecording();
if (record_err != SDKERR_SUCCESS) {
    throw std::runtime_error("start_raw_recording_failed");
}

GetAudioRawdataHelper()->subscribe(new MyAudioDelegate());
```